**Requests that call for an instrument data converter**

A scientist may ask to convert an instrument file, to standardize lab data, to get results ready for upload to a LIMS/ELN system (laboratory information management system or electronic lab notebook), or to produce parser code for a production pipeline. These four requests are the common triggers named by `instrument-data-to-allotrope`, a skill in the bio-research plugin of Anthropic's anthropics/knowledge-work-plugins repository. They share one underlying need, which is instrument data in a standard form for a LIMS, a data lake or later analysis.